**Q: Where does the supplier-picking skill from Anthropic's inventory agent workshop live, and is anyone still updating it?**

The skill is called `supplier-selection`, and it is a SKILL.md file in Anthropic's GitHub repository anthropics/cwc-workshops. Its directory is `agent-decomposition/.claude/skills/supplier-selection/`. The file belongs to StockPilot, the workshop given as Workshop W5 at Code with Claude 2026. In that workshop, participants decompose an inventory-management agent for an outdoor-gear retailer using Skills, code execution and one subagent.

Nobody is keeping it up to date. The workshop's README labels the contents as workshop materials that are not maintained and do not accept contributions.